**Isn't `sub` always the same for a given person?** *I've treated it as a stable user ID for years. A reviewer flagged it in our Microsoft Entra ID setup for self-hosted Claude Managed Agents, and I don't see why.*

Your reviewer is right. Entra ID hands the same person a different `sub` (subject) in each client application. With the default setting, a self-hosted Claude Managed Agents server would record someone who signs in through two applications as two creators. That matters because callers with the `developer` or `user` role see only what they created.

Add this line to the Entra ID issuer entry, the provider's block under `auth.issuers` in the settings file:

```yaml
subject_claim: oid
```

The server then identifies the person by the `oid` claim and records one creator.